**Q: I assumed my Zoom bot has to call something on the video controller after joining to shut its camera off. Is that right for the Windows Meeting SDK?**

Not if it joins with `isVideoOff = true`. According to the Windows Meeting SDK guide in the partner-built Zoom plugin, found in Anthropic's knowledge-work-plugins repository, video is off by default when a bot joins a meeting with that setting. The guide's advanced bot example keeps video off without any action call on the `IMeetingVideoController`. It only fetches the controller from the meeting service with `GetMeetingVideoController()` and registers an event listener on it:

```cpp
IMeetingVideoController* videoCtrl = meetingService->GetMeetingVideoController();
videoCtrl->SetEvent(new VideoEventListener());
// Video off by default when joining with isVideoOff = true
```